**A mostly accurate answer that was graded false**

Leaving out one key point was enough to fail a question, even when every statement in the answer was true. In a recorded evaluation, a response explained the difference between tool_use deltas and text deltas in Claude API streaming but said nothing about the delays between tool_use events, which the reference answer included. It received `<is_correct>false</is_correct>`. The grader that applied this standard was the LLM judge, Claude 3.5 Sonnet, in the Claude Cookbook guide to retrieval augmented generation (RAG) published on July 2, 2024.